**Duplicates or gaps in a paginated MCP list**

A client assembling a list from several pages may find the same tool twice, or notice that an entry never showed up. In the Model Context Protocol (MCP), version 2026-07-28 of the specification, this can happen when the server's data changes in the interval between page fetches. The protocol offers no cross-page consistency guarantee for paginated list results. Clients that need a consistent view of the full list SHOULD fetch it again from the beginning, leaving out the cursor.